**Decision guide: which Spend Limits API call changes a member's cap?**

The Spend Limits API, available only to Claude Enterprise organizations through an Enterprise Admin API key, offers several ways to act on a member's monthly spend limit. Every write below requires the `write:spend_limits` scope.

**One member needs a different cap and has not asked for it.** Call `POST /v1/organizations/spend_limits` to set a per-user override. It upserts on `(scope, period)`, so the same call creates a limit or replaces an existing one in place.

**A member has a pending increase request and you agree.** Use `POST /v1/organizations/spend_limit_increase_requests/{id}/approve`. It writes the per-user limit and marks the request `approved`. You must decide the `amount`, since members' requests carry no figure. Setting the limit directly would leave the request pending.

**A member has a pending request and you decline.** Use `POST /v1/organizations/spend_limit_increase_requests/{id}/deny`. In the Python SDK:

```python
client = anthropic.Anthropic()

client.beta.organization.spend_limits.increase_requests.deny(
    "slir_01AbCdEfGhIjKlMnOpQrSt", suppress_notification=True
)
```

Leave out `suppress_notification` if you want Anthropic's default email to reach the member.

**A member should return to the standard cap.** Send `DELETE /v1/organizations/spend_limits/{spend_limit_id}` for the override. The member then falls back to whatever seat-tier, group, or organization default they inherit.

**A whole seat tier, group, or organization needs a new default.** Make that change in claude.ai settings. The set endpoint takes only `scope.type: "user"`, and the delete endpoint cannot remove seat-tier, group, or organization-level rows.